**A pairing session on file expiry (Claude Files API, Anthropic C# SDK)**

Two developers are working on a tool that uploads meeting handouts for Claude to read. This is on the screen:

```csharp
FileMetadata temporary = await client.Files.Upload(new FileUploadParams
{
    File = new BinaryContent
    {
        Stream = File.OpenRead("doc.pdf"),
        FileName = "doc.pdf",
        ContentType = new("application/pdf"),
    },
    ExpiresInSeconds = 86400,
});
Console.WriteLine($"{temporary.ID} {temporary.ExpiresAt}");
```

**Ines:** Our meetings last thirty minutes. Can I drop 86400 to 1800?

**Tom:** No. `ExpiresInSeconds` has a floor of 3,600, which is an hour, and a ceiling of 7,776,000, which is 90 days. It also has to be a whole number. The 86400 you have now sits inside those bounds.

**Ines:** Suppose the meeting slips a week. I'd push the expiry back.

**Tom:** That option doesn't exist. The countdown begins when the upload happens, and the value is locked from then on. If the meeting takes place after the deadline, a message that references the handout fails.

**Ines:** How do I see the deadline I ended up with?

**Tom:** Your last line prints it. `ExpiresAt` is on the `FileMetadata` that `Upload` returns. Since we call `client.Files` with no beta header, a file without an expiry shows `null` there. Requests that carry the old `files-api-2025-04-14` header are different: the field comes back to them only when an expiry was set.

**Ines:** So I can tell the team that the handout is definitely erased at that time?

**Tom:** Don't promise that. Expiry isn't a guaranteed-deletion control. Read the File expiration part of `https://platform.claude.com/docs/en/build-with-claude/files.md` before building any data handling on it.